The Claude Agent SDK makes it possible to build agents that explore external systems autonomously, with no workflow defined in advance. A traditional workflow automation runs through a fixed list of steps. A research agent built on the SDK instead changes its strategy according to what turns up: it pursues promising leads, synthesizes sources that conflict with one another, and judges when it has gathered enough information to answer the question.